A build engineer named Tomasz lets his Python agent start long test suites in the background. To learn when a suite ends, he wrote a loop that checks the process list every few seconds, and it cannot tell a crash from a clean finish.

That polling is unnecessary with the Python Agent SDK, which sends a `TaskNotificationMessage` when a background task completes, fails, or is stopped. The message is a dataclass that subclasses `SystemMessage` and arrives in the same stream as the other messages. Background tasks include Bash commands started with `run_in_background`, Monitor watches, and background subagents, so one handler covers his test suites and any subagents Claude launches in the background.

```python
async for message in query(prompt="Run the full test suite in the background"):
    if isinstance(message, TaskNotificationMessage):
        print(message.task_id, message.status)
```